Does routing model calls through your own gateway always require a provider change on self-hosted Claude Managed Agents? It doesn't, provided the gateway speaks the Claude API's request format and expects a single long-lived credential. The server then stays on `anthropic`, its default provider, with `ANTHROPIC_BASE_URL` holding the gateway's address. Supply the credential through `ANTHROPIC_API_KEY` or `ANTHROPIC_AUTH_TOKEN`. A leftover `ANTHROPIC_API_KEY` gets sent in place of the token, so a change that adds the token must also remove the key, either from `.env` (Docker Compose) or from the Kubernetes Secret `cma-server-upstream`. That Secret is named differently when the server values file has `earlierNames: true`.